**Test plan: an upload wrapper for Create a version**

The wrapper under test sends Create a version requests to the Claude Platform Plugins API from a Python SDK client with `max_retries` set to `0`. That setting makes each call exactly one request, so a response describes the only attempt. With the default, a call can send the upload up to three times, and the "stored" column below would be unreliable.

| Simulated response | Stored? | Expected behavior |
| --- | --- | --- |
| `400`, `401`, `403`, `413` | No | Stop so that the cause gets fixed. |
| `429` | No | Wait for the time in `retry-after`, then resend. |
| `404` | Almost never | Check the IDs sent and the other causes of a `404`. If none fits, handle it as a `5xx`. |
| `409` | Almost never | Follow the endpoint's own failure handling. |
| `503`, `error_code: "registration_pending"` | Yes | Upload the same files again to rerun skill registration. |
| Other `5xx`, or no response | Possibly | Find out whether the upload was stored. |

A wrapper that also creates plugins needs one more case: on `409 plugin_name_taken`, it first checks whether its own earlier attempt made the plugin.

Three sequence tests start from `registration_pending`, which means that the files were stored but their skills were not fully registered with claude.ai:

1. The second upload succeeds. The wrapper continues with the version in the second response.
2. The second upload returns `registration_pending` with `x-should-retry: true`. The wrapper waits for `retry-after` and uploads again, and it stops at a configured limit because every upload adds a version.
3. The second upload returns `registration_pending` with `x-should-retry: false`. The wrapper stops and reports the `request_id` for a support request.